Three different Claude models power a code-review bot on Claude Platform on AWS, yet the AWS bill has only one Claude row. The developer suspects that two models went unbilled.

One row is the expected result. Claude Platform on AWS bills through AWS Marketplace in Claude Consumption Units (CCUs), a unit used only for marketplace invoicing, and the AWS bill shows a single CCU line item. Anthropic produces the quantity in four steps:

1. It rates token usage in USD at the standard per-model, per-feature rates, the same as the model pricing table.
2. It applies any negotiated discount.
3. It converts the result at $0.01 USD per CCU.
4. It reports the CCU quantity to AWS Marketplace hourly.

If the three models' usage comes to $30, $12, and $8 with no discount, the $50 total becomes 5,000 CCU.